**I tried posting to `/anthropic/v1/messages` on Amazon Bedrock's `bedrock-runtime` host. Isn't that the URL for Claude?**

That path belongs to a different endpoint, `bedrock-mantle`. A raw HTTP request to `bedrock-runtime` carries the region in the host name and the inference profile ID (a routing prefix plus the base model ID) in the path. For Claude Opus 5.6 in `us-west-2`:

```text
https://bedrock-runtime.us-west-2.amazonaws.com/model/global.anthropic.claude-opus-5-6/invoke
```

Send the body with `content-type: application/json`. It holds the API version, the token limit and the conversation:

```json
{
  "anthropic_version": "bedrock-2023-05-31",
  "max_tokens": 1024,
  "messages": [{"role": "user", "content": "Hello, world"}]
}
```

The request also needs signing with your AWS credentials. Because Claude Opus 5.6 is a Covered Model, meet its data retention requirement before calling it.